**Getting rid of spinners and box-drawing lines in Claude Code**

When spinners, animated progress indicators, text redrawn in place, or box-drawing lines get in the way of following the Claude Code CLI, one feature handles them all. The moving and redrawn elements turn into ordinary text in reading order, and decorative characters are dropped. Claude Code calls this feature screen reader mode and includes it in version 2.1.181 and newer.